**`sandbox.filesystem.disabled`**

`sandbox.filesystem.disabled` is a setting in Claude Code, Anthropic's agentic coding tool for the terminal. It arrived in version 2.1.216. The setting skips the sandbox's filesystem isolation, but network egress control, the control over outbound network traffic, stays in place. It therefore removes only one of the two protections: the filesystem side is switched off and the network side keeps working.